An eval dataset is the set of sample inputs created in step 2 of a prompt evaluation workflow for Claude. Its records should represent the types of questions or requests the prompt will handle in production. Each record is interpolated into the prompt template, the prompt text with a placeholder for the input. A small teaching example holds three questions: "What's 2+2?", "How do I make oatmeal?" and "How far away is the Moon?"